The SDK call `agents.create()` in Claude Managed Agents is the in-code equivalent of writing an agent definition file and syncing it with the `ant apply` CLI command. It suits cases where agents must be provisioned programmatically. For any agent that a human maintains, files plus `ant apply` are the preferred route. A Python SDK call looks like this:

```python
agent = client.beta.agents.create(
    name="Provisioned agent",
    model="claude-opus-5-6",
)
```